An unqualified "Eligible" under HIPAA and a qualified one under zero data retention (ZDR): this is the data handling profile of the Claude Platform tool that saves Claude's notes as files between sessions. The Covered Models restriction is attached to the ZDR status alone. Nothing comparable appears for HIPAA, where no further details are given. The tool with this pair of statuses is the memory tool, sent as `memory` in requests to `/v1/messages`.